Previously recorded events survive an off period of the Compliance API. Suppose an organization admin in a standalone Claude Console organization without Enterprise Frontier Safeguards switches it off on Monday and on again on Thursday. The events captured before Monday still exist, and new activity is recorded again from Thursday. That is the effect of turning the Compliance API off and on: a pause in recording, with no deletion.